Amara builds a search panel for a museum's catalogue, displayed inline in the chat. The matching objects show up, but curators want the word that was searched for highlighted in each description, and the results alone don't tell the panel what that word was.

For an MCP app widget built on `@modelcontextprotocol/ext-apps`, the handler is `app.ontoolinput = ({ arguments }) => {...}`. The messaging reference in Anthropic's `build-mcp-app` skill says it fires with the arguments Claude passed to the tool. It is useful when the widget needs to know what was asked for, and the reference's own example is highlighting the search term.

This handler carries the request, while `app.ontoolresult` carries the tool's return value. Amara reads the search term from the arguments in `ontoolinput` and marks it when she renders the data from `ontoolresult`.